**Overheard at planning: one feature, three services**

Two engineers were deciding where to use server-side fallback, the beta Claude feature in which the API retries a refused request on another model when the request includes `fallbacks`.

"The research agent first," said Priya. "It gets the most refusals."

"It runs on Managed Agents," Tomás said, "and the feature isn't available there. It's a Messages API feature only. We handle the agent's refused turns ourselves."

"Then the overnight job that summarizes tickets. That one uses Messages requests."

"Through batch processing, though. A request can't combine `fallbacks` with batch processing."

"Which leaves the live chat. It calls the Messages API on Claude Models on Google Cloud (Anthropic managed). Is that covered?"

"Yes, in beta. That platform and the Claude API are the two on the list."

"Chat is on Claude Mythos 5.1 and we may move to Fable."

"Both directions are fine. Claude Mythos 5.2 and Claude Mythos 5.1 are listed, and so are Claude Fable 5.2, Claude Fable 5.1 and Claude Fable 5."

Priya opened the chat repository. "We already have the client-side fallback middleware here, where the SDK retries. Can I leave it as a second safety net?"

"No. That's another conflict, so it comes out of any request that sets `fallbacks`. A fallback credit token is the third: it can't share a request with the field either."

They recorded the result. Chat gets `fallbacks` plus the `server-side-fallback-2026-07-01` beta, with the middleware removed. The batch job and the agent stay as they are.